Analysts at a market research firm complain that they click a confirmation every time Claude reads a file from Google Drive. Their administrator wants to let them skip that, and also wants Slack out of Claude's reach for this team.

Two levels on the Connectors tab of the Claude Enterprise role editor fit. Setting Google Drive to "Always allow" makes every tool on that connector available, and members can then set their own approval to "Always allow" to skip the per-call confirmation. The role grant permits that choice, and each analyst makes it in the personal approval menu. Setting Slack to "Blocked" hides the connector, so Claude can't see it or call it.

Both affect only members whose role is "Custom," and a stricter organization-wide tool policy still takes precedence over the role's grant.